**New to this. Claude Desktop connects to my Linux server over SSH, then says it "couldn't verify the API connection's certificate". Where do I fix that?**

On the server, not on your laptop. If your Linux remote machine needs a proxy or a CA certificate (a certificate authority file used to verify connections), a Claude Desktop SSH session can show one of these messages:

* `The connection from <host> to the API failed`
* `Claude Code on <host> couldn’t verify the API connection’s certificate`

Set the proxy and CA variables, such as `HTTPS_PROXY` and `NODE_EXTRA_CA_CERTS`, in `~/.claude/settings.json` on that remote machine. If the file already has keys in it, keep them and add the variables alongside them instead of overwriting the file.